**Q: Customer-managed encryption keys for Claude artifacts: supported or not?**

Supported. Anthropic added support for customer-managed encryption keys, meaning encryption keys that the customer manages, to Claude artifacts. The change was announced in the changelog entry that took Claude Docs, Claude Slides, and Claude Design out of beta, where Anthropic wrote that "Artifacts now support customer-managed encryption keys." Two other artifact changes appeared in that same entry: admins choose which artifact templates their organization uses, and users can share with people outside their organization if their admin allows it.